There is a group of actions that none of the Python Agent SDK's permission modes approves automatically. The modes are the six `PermissionMode` values: `"default"`, `"acceptEdits"`, `"plan"`, `"dontAsk"`, `"bypassPermissions"` and `"auto"`. A developer might try to approve one of these actions ahead of time through a permission rule, but they also fall outside what an allow rule can pre-approve.